`compactBeforeNextTurn()` is the TypeScript, Java and PHP name of the helper that makes the Claude SDK tool runner (beta) compact its conversation before the next turn. Python spells it `compact_before_next_turn()`, Ruby `compact_before_next_turn`, and C# and Go `CompactBeforeNextTurn()`. This is compaction on demand, where you choose when the history is shortened. The call requires a beta header, and it doesn't work while the runner's `context_management` includes a `compact_20260112` entry for threshold compaction.